The retry branch in a freight-quoting service never runs. Its developer wrote a check for general API failures at the top of the catch block and a check for "slow down" responses beneath it, and every error is swallowed by the first.

Inheritance explains the symptom. In the Claude API TypeScript SDK, all typed error classes extend `Anthropic.APIError`, so a `RateLimitError` also passes `instanceof Anthropic.APIError`. The checks have to run from most specific to least specific, which places the base class last:

```typescript
if (error instanceof Anthropic.RateLimitError) {
  console.error("Rate limited - retry later");
} else if (error instanceof Anthropic.APIError) {
  console.error(`API error ${error.status}:`, error.message);
}
```

`Anthropic.APIError` has a typed `status` field, which the final branch uses to record which error occurred. The subclasses have that field too, since they extend the base class.